**Fallback chain with several models: what does the response look like?**

*Claude API, server-side fallback beta. What comes back if two models decline and a third answers? What if all of them decline?*

When a fallback model answers, `content` holds one `fallback` block, a marker of the switch between models, for every model that declined. `usage.iterations` lists a `message` entry for each declining model and then a `fallback_message` entry. Two declines and an answer therefore give two blocks, two `message` entries and a `fallback_message`. An attempt that runs server tools contributes more than one entry.

If every model declines, you get one `fallback` block per handover, the iterations keep the same shape, and `stop_reason` is `refusal`. A `fallback_message` entry shows that a fallback model ran, so check `stop_reason` before treating the turn as answered.